Receiving `claude_tag_credentials_not_enabled` follows an attempt to delete a credential from a Claude Tag Bundle when the organization can't use the credential endpoints. The Claude Tag API (beta, Claude Enterprise organizations only) sends it with status `403`, and the message itself names the workaround:

```text
Bundle Credentials are not enabled for this organization; an organization owner can delete the credential in claude.ai
```

Ask an organization owner to carry out the deletion there.